Retrying a customer-managed encryption key (CMEK) on claude.ai takes four steps: click **Add key**, select the checkbox, click **Continue**, and click **Add**. The dialog box comes back holding the details entered earlier. Before retrying, find what made the check on the key fail, which is one of the verification failures for AWS KMS, Google Cloud KMS, or Azure Key Vault. The message that signals this failed check is "The encryption key couldn't be added."